**Q: I'm writing a parser for browser tool calls in the Claude API's beta Messages responses. Do hold, hover, JavaScript and keypress calls each look different?**

Their outer shape is the same. `BetaBrowserHoldKeyToolUseBlock`, `BetaBrowserHoverToolUseBlock`, `BetaBrowserJavaScriptExecToolUseBlock` and `BetaBrowserKeyToolUseBlock` each have `type: "tool_use"`, an `id` string matching `^[a-zA-Z0-9_-]+$`, an `input`, a `name`, `toolset_name: "browser"` and an optional `caller`. Two parts are specific to the action: `name`, which is "hold_key", "hover", "javascript_exec" or "key" respectively, and `input`, whose type depends on the action.

A hover block, with a made-up `id`:

```json
{
  "type": "tool_use",
  "id": "example_id-1",
  "name": "hover",
  "toolset_name": "browser",
  "input": { "target": { "type": "ref", "ref": "ref_7" } }
}
```

Your parser can read `name` to decide how to interpret `input`.